**With `strict: true` set, Claude's tool input always matches my schema, no exceptions, right?**

Not quite. Strict tool use in the Messages API makes the input Claude writes match the tool's `input_schema`, but as of October 2026 there are three cases in which the input can still fail to match. One is after a refusal. Another is a response that gets cut off at `max_tokens`. The third is an `enum` or `const` string that comes back in different capitalization.

If your schema was generated from a Pydantic class in Python, calling that class's `model_validate()` on the input Claude wrote checks it against the same rules.